Suppose a maintainer worries that his recurring review agent, once it remembers the last pass, will overlook files added since then. The risk is real: a resumed session can answer from files it already read. The Claude Cookbook's scheduled repository reviewer, built on the Python Claude Agent SDK, handles this in its follow-up prompt, whose first instruction is to list the repository's files again and then read the source files as they stand now.

The prompt then tells the resumed agent where each part of its answer goes:

- `previous_review_id`: the id of the most recent review in the conversation
- `previous_finding_ids`: the ids of the findings that review reported
- findings that still apply, under their earlier ids
- `resolved`: ids of previous findings that no longer apply
- anything newly wrong, as a new finding with a one- or two-sentence summary
- `review_id`: the new review's id, echoed back